An event planning assistant gives Claude two kinds of tools: server tools, plus the company's own client tools for booking rooms and checking calendars. The tool loop was written on the assumption that a response would contain calls of one kind or the other. That rarely caused trouble on Claude Opus 5.5, but after the upgrade to Claude Opus 5.6 some bookings get skipped.

Mixed responses are the case to examine. Claude Opus 5.6 calls server tools and client tools in the same response more often than Claude Opus 5.5 does. This is a behavior difference, and it can affect an application even when the API returns no error, so a weak spot in the loop may go unnoticed.

Any application that offers both kinds of tools should check its tool loop. For this assistant, a useful test is a response containing both kinds of call, confirming that the booking call still runs.